Using AI as a thinking partner, an educator can improve a course's design, build learning materials that are coherent, and develop authentic assessments, all while showing students what responsible AI collaboration looks like. This is how the AI Fluency Framework gets applied to an individual's own teaching practice in the Claude Academy course called "AI Fluency for educators".